# Questions and Answers About Twinkle Hub

**What is Twinkle Hub?**
It is a listing in the Claude marketplace on claude.com that makes government and parliamentary open data queryable through one interface. Legislation, court rulings, parliamentary records and procurement are the categories that its summary names.

**Which places does it cover?**
There are seven jurisdictions. Five are in Asia (Taiwan, Hong Kong, South Korea, Japan and Singapore), and the other two are the United States and the United Kingdom.

**What is listed for the United Kingdom?**
The UK entry has four items: parliamentary bills, members, food hygiene ratings and the national data catalogue.

**Is there property or procurement data?**
For Taiwan, both are listed. Procurement tenders and awards are covered from 2015 onward. On the property side, Twinkle Hub includes three kinds of Taiwanese registry: real-estate transaction, pre-sale and rental.

**How often is the data updated?**
The listing says the refresh is daily and runs behind automated quality gates.

**What happens when an upstream source goes wrong?**
According to the listing, the pipeline halts instead of publishing bad data. This applies when a source that Twinkle Hub draws from breaks, when it sends back a row count that is implausible, or when its structure changes.

**Which tools does Twinkle Hub expose?**
The listing names three: `discover_tools`, `execute_tool` and `inspect_tool`.